**Q: My `logs.jsonl` of Claude Desktop activity gets wiped whenever the OpenTelemetry Collector restarts. I skipped the rotation settings because disk space isn't a worry. What's going on?**

Skipping `rotation` is the cause. Without it, the collector's file exporter empties the file each time the collector starts. When you store logs from Claude Desktop on third-party (3P), add this block under the file exporter:

```yaml
rotation:
  max_megabytes: 100
  max_backups: 0
  max_days: <days>
```

`max_megabytes` is the size at which the exporter starts a new file. `max_backups: 0` puts no limit on the number of earlier files. `max_days` deletes earlier files after that many days, so choose a number that covers the period you want to analyze.